**NuGet and Gradle settings need a different route**

A mobile developer builds a .NET service and an Android app on the same Windows machine. She got npm and pip to use her personal settings inside the sandbox, but finds nothing equivalent offered for her other two package tools.

`windowsProfileReadEnv`, the Anthropic Sandbox Runtime function (Windows alpha) that returns variables pointing sandboxed tools at the user's configuration, has no variable for NuGet or Gradle. Her files are readable under the profile read grant, but the tools must be directed another way.

For NuGet, no variable names the user file. She passes `--configfile`, or keeps a `NuGet.Config` in or above the project.

For Gradle, no variable names `gradle.properties`, and `GRADLE_USER_HOME` would move the caches too. She passes the properties as `ORG_GRADLE_PROJECT_<name>` variables or with `-P`.